Writing contributor guidelines for a community radio station's scheduling bot, Dana wants each YAML file to state which structure it is supposed to follow. So far she has been pasting lists of field names into comments.

YAML files for `ant apply` (`ant` CLI 1.30.0 or later), which creates and updates Claude API resources from files, can instead point to a JSON schema. The pointer is a `yaml-language-server` comment on the first line, and the URL depends on the resource kind. For `environments/cloud.yaml`:

```yaml
# yaml-language-server: $schema=https://platform.claude.com/schemas/ant/beta/environment.json
name: review-env
```

For `memory_stores/review-notes.yaml`:

```yaml
# yaml-language-server: $schema=https://platform.claude.com/schemas/ant/beta/memory_store.json
name: Review notes
```

Both URLs sit under `schemas/ant/beta/`, ending in `environment.json` for an environment and `memory_store.json` for a memory store. Below the comment, each file holds the request body for that kind's create endpoint.